**Subtle tone criteria, and I worry a small judge won't catch them. Is paying for Opus justified in my Claude app eval?**

That is the case where `claude-opus-5-6` is worth its cost: quality criteria nuanced enough that a weaker judge would miss the point. The other two options serve different needs. `claude-haiku-5-5` is cheap and fast enough to grade on every pull request, and `claude-sonnet-5-6` is the balanced middle.

The choice works the same way whether the judge scores one output against a rubric (pointwise) or picks the better of two outputs (pairwise).

One restriction applies to all three: avoid using the exact model under test as its own judge. If your app itself runs on `claude-opus-5-6`, grade it with a different model.